**The same security team under two names**

Nadia's company keeps its public projects on github.com and its internal code on another GitHub host, `acme.ghe.com`. The security team exists in both places under different names, and she wants a single rules file to name it on each.

In a Claude Approvals policy file shared across GitHub hosts, list each login and team once per host. The prefix is `github:` for github.com and the hostname for any other host:

```yaml
verdict: { claude: comments, seats: [{ count: 1, from: [github:acme/security, acme.ghe.com:corp/security] }] }
```

For bots other than `bot:claude` and `bot:github-actions`, the host goes first, as in `github:bot:renovate`. If Nadia's file covered only one host, she would write the names with no prefix, such as `acme/security`.